**Q: I'm adding a `send_email` tool to the Claude API tool runner. It asks for confirmation before calling anything risky, right?**

It doesn't. The tool runner (beta), the SDK helper that drives the tool-use loop, executes your tool functions automatically whenever Claude requests them. A request for `send_email` therefore runs your function. For tools with side effects, such as sending emails, modifying databases or making financial transactions, the safeguards are yours to build. Validate the inputs, and put destructive operations behind human approval. The recommended way to add that approval is a manual agentic loop, in which your own code checks with a person before calling the function.